**Our script manages MCP tunnels through the Admin API at `/v1/organizations/tunnels`. Is that still the right place?**

That's the old location. On June 22, 2026, the management API for MCP tunnels, which is a research preview, moved to `/v1/tunnels` on the Claude API. The new surface uses the `workspace:manage_tunnels` WIF scope and this beta header:

```
anthropic-beta: mcp-tunnels-2026-06-22
```

The move didn't cut your script off on that date, because the previous Admin API surface remains available during a migration window. Plan to update the path, the header, and the scope so that you're on `/v1/tunnels` before the window ends.